# A conversation about caching Claude Enterprise Analytics API responses

Two engineers are planning a cache in front of the Claude Enterprise Analytics API, which reports engagement, adoption, and cost data for Claude Enterprise organizations.

**Tomas:** Can one expiry rule cover every endpoint?

**Ingrid:** No, there are two freshness models. User activity, summaries, projects, skills, and connectors are the engagement and adoption endpoints. Each returns a snapshot for a single day, typically ready by about 13:00–13:30 UTC the next day. Before that, the newest day is usually 2 days behind the current UTC date. History begins on January 1, 2026.

**Tomas:** So I warm the cache at 13:30 UTC.

**Ingrid:** Don't rely on the clock. Upstream pipelines sometimes run late, and freshness differs by query. Ask for the date you want. If it isn't ready, the 400 error names the most recent available day. A day still missing well past the usual 1-day lag usually means a pipeline failure on Anthropic's side, and we contact support if the gap persists.

**Tomas:** What about the cost and usage endpoints?

**Ingrid:** Those are legacy but still supported, and new integrations should use the Usage and Cost Analytics API. Their data typically lands within 4 hours of the usage, though it might need up to 24. Values can change afterward, and no fixed date makes a month final, so a cached month can go stale.

**Tomas:** I planned to send only `starting_at`.

**Ingrid:** Then `ending_at` defaults to now or 31 days after `starting_at`, whichever is earlier. That range can extend beyond the `data_refreshed_at` timestamp in the response. Anything after that timestamp is incomplete, and earlier data might be as well, so keep the timestamp with each cached response.